Turning coordinator notifications on or off through one frontmatter field, `enabled: true/false`, is possible because the hook consults that field before sending anything. It reads `enabled` together with `coordinator_session` and `agent_name` from `.claude/multi-agent-swarm.local.md`, notifies the coordinator when enabled, and makes a quick exit if the file is missing. The hook is `agent-stop-notification.sh` in the multi-agent-swarm plugin, which the plugin-settings skill of the plugin-dev plugin (anthropics/claude-plugins-official) presents as a real-world use of Claude Code plugin settings files.